**Q: Am I right that Copy.ai picked Anthropic because it needed more than a model that simply generates text?**

Yes. According to Anthropic's case study, Copy.ai, a go-to-market AI platform, chose Anthropic because Claude could go beyond simple text generation and deliver complex cognitive tasks. The case study described those tasks as well suited to marketing and content creation, fields in which creativity and brand consistency matter. When the case study appeared, the models that Copy.ai was using were those of the Claude 3 family: Opus, Sonnet and Haiku.